**Fields of `claude_skill_served_version_updated`**

`claude_skill_served_version_updated`, returned by the Claude API's `GET /v1/compliance/activities`, describes an update to a skill's served version, the one members get. `trigger` gives the cause: "library_publish", "manual", "save" or "unspecified". `scope` says whether the skill is the member's own or the organization's, with the values "organization", "personal" and "unspecified". `to_skill_version` is the number of the served version after the update. The optional `from_skill_version` is the number before it. That value equals `to_skill_version` when the version was already being served, and it is unset when the skill had no served version or the number could not be read.